**Q: My understanding is that in trade-study-report, a design that breaks a must-have requirement gets thrown out instead of marked down. Is that correct?**

That's correct. The trade-study-report skill in Claude for Manufacturing checks constraint compliance separately from scoring. An option that violates a hard constraint is disqualified, not simply given a lower score. The skill treats disqualification and low scoring as different things and calls mixing them a common error, so it keeps them apart throughout. A disqualified option never appears in the ranked comparison. It goes in its own list, with the violated requirement named.